Which library actually moves requests between Python code and the Claude API depends on the SDK's major version. Under the 0.x releases of `anthropic` it was `httpx`. Version 1.x swapped it for a maintained fork of that same library, named `httpx2`. One consequence is quiet: HTTP mocking tools and tracing instrumentation that patch `httpx` silently stop seeing the SDK's traffic once a project is on 1.x.